A hospitality startup's booking assistant ran on version 0.2.0 of the Anthropic C# SDK until Mei updated it. Afterward, date variables no longer matched, `using` lines failed to resolve, and some class names seemed to have vanished. Version 10.0.1 (2025-11-18) explains these symptoms, because it made four breaking changes. It used `DateTimeOffset` instead of `DateTime`. It flattened the service namespaces. It renamed some types. It also began interpreting null as omitted in some properties, so a null in those properties counted as a value left out. Mei should switch the affected variables to `DateTimeOffset`, correct the namespace imports, and adopt the new type names. The null change applied to some properties rather than all, so she should review each place where her code sets a property to null on purpose.